**We have three Claude Haiku 5.5 workloads: invoice field extraction at volume, a coding agent, and a report writer with strict formatting rules. One effort setting or three?**

Match `output_config.effort` to each job. Claude Haiku 5.5 is built for high-volume, latency-sensitive tasks such as classification, extraction and routing, and it accepts all five levels.

If the extraction requests are simple, they fit `low`, the cheapest and fastest level, which also suits chat and short tool tasks. Start the coding agent at `medium`, the default and the starting point for most work, agentic coding included. The report writer fits `high`, meant for knowledge work, longer agent tasks and strict instruction following.

Be careful with `low` in long agent prompts, where Claude Haiku 5.5 is more likely to skip a search or check, or stop early.